**Can one global delta accumulator serve my Managed Agents session stream and three subagent streams? It would be less code.**

Use four of them, one per connection. An accumulator is the piece that collects live-preview fragments (`event_delta` events) into running text until the final buffered `agent.message` arrives. In Claude Managed Agents (beta), each connection previews only the thread it is reading: the session-level stream covers the primary thread, and each `GET /v1/sessions/{sid}/threads/{tid}/stream` connection covers its own child thread.

So the rule is a separate accumulator instance for every stream you open with `event_deltas[]`. Create the instance when you open the connection and feed it the events from that connection only.